**We've been planning to collect Cowork and Claude Code conversation content with OpenTelemetry. Is that still the preferred route?**

For retrieving session content, Anthropic recommends the Compliance API. Its session endpoints, available to Claude Enterprise organizations, let you query and export transcripts over HTTPS with a Compliance Access Key that has the `read:compliance_user_data` scope, and Anthropic hosts the infrastructure.

OpenTelemetry-based alternatives do exist for those two products: Cowork's OpenTelemetry logging and Claude Code monitoring. They work by pushing data to your OTLP collector. An admin configures the OTLP endpoint and content-capture settings, and you run the collector and storage yourself. If session content is the goal, start with the Compliance API.